Helen answers the same two questions from staff every week: does the company have this connector, and why can nobody ask for it? She wants her internal status page to answer both.

Two fields on a Connector Request, the object returned by Approve Connector Request in the Claude Admin API, cover them. `connector_id` is the ID of the organization's Connector for the directory listing, prefixed `mcpsrv_`, however it was added. It is null while the organization has none, including after it removed one. `blocked` is a boolean that says whether a Connector Request Block is set, so that members cannot ask for the connector.

```json
{ "connector_id": null, "blocked": true }
```

This excerpt describes a connector that the organization lacks and members cannot request. The beta Connectors API serves Claude Enterprise organizations, not Claude Platform (Claude Console) organizations or those with HIPAA readiness enabled.